Fatima is testing a support prototype and wants her log to show, for each question, whether Claude simply replied or asked to run her function. Reading raw responses by eye has become tedious.

With `tool_choice` set to `auto`, where Claude decides whether to call a tool, either outcome is possible. The Claude Cookbook "Tool choice" notebook, which uses the Anthropic Python SDK and `claude-haiku-5-5`, tells them apart by the type of the last content block:

```python
last_content_block = response.content[-1]
if last_content_block.type == "text":
    print("Claude did NOT call a tool")
    print(f"Assistant: {last_content_block.text}")
elif last_content_block.type == "tool_use":
    print("Claude wants to use a tool")
    print(last_content_block)
```

A `"text"` block means Claude answered without a tool, and `"tool_use"` means it wants one. Claude Haiku 5.5 may return thinking blocks before the `tool_use` block, so checking `type` matters.